**Calling Get Queue Statistics with curl on the Claude API**

Get Queue Statistics is the beta Claude API endpoint that returns statistics about an environment's work queue. The curl call below goes to `api.anthropic.com`, puts the environment's ID in the path through `$ENVIRONMENT_ID`, sets the version and beta headers, and passes the API key from `$ANTHROPIC_API_KEY` as a Bearer token.

```bash
curl https://api.anthropic.com/v1/environments/$ENVIRONMENT_ID/work/stats \
    -H 'anthropic-version: 2026-10-21' \
    -H 'anthropic-beta: managed-agents-2026-04-01' \
    -H "Authorization: Bearer $ANTHROPIC_API_KEY"
```